**`CLAUDE_CONFIG_DIR` and user-level rules**

Setting `CLAUDE_CONFIG_DIR` changes where Claude Code's user-level rules belong. User-level rules are the personal rule files that apply to every project on your machine, normally kept in `~/.claude/rules/`. With the variable set, keep them in `$CLAUDE_CONFIG_DIR/rules/` instead. Existing rules can stay where they are: make `$CLAUDE_CONFIG_DIR/rules` a symlink to `~/.claude/rules`, and you keep using the same files.